**Comparison: Three Ways the Lusha Plugin for Claude Finds People and Companies**

The Lusha plugin in the Claude marketplace has three components that return contact data. They differ mainly in what the user starts with.

| Component | Starting point | What it returns | Example request |
|---|---|---|---|
| enrich-contact | A person | Verified phone numbers, email and company context | "get me the contact info for [person]" |
| prospect | A description of whom to find | A targeted list of contacts or companies from Lusha, with verified phone numbers alongside emails | "find me [title] at [company type]" |
| lookalike-prospect | A set of references | Similar companies or contacts, enriched with verified phone numbers | "find companies like my best customers" |

A user who already knows a name needs enrich-contact, which is also meant for phrasings such as "look up [name]" and "find [name]'s phone number". Someone who knows a job title and a kind of company, but no names, turns to prospect. When the best description of the target is a group of existing examples, lookalike-prospect works in two stages: it first finds similar companies or contacts, and then it enriches those results with phone numbers.

Verified phone numbers appear in the description of all three components.

Lusha's listing recommends the plugin for four jobs: building prospect lists, researching accounts before a call, qualifying inbound leads, and natural language prospecting inside Claude. The example requests in the table are of that last kind, written as ordinary phrases.